The Computer Use Best Practices quickstart is a project that Anthropic's `browser-use-demo` README recommends for seeing common patterns that make computer- and browser-use agents more reliable and cost-effective. Seven patterns are listed for it: explicit tool definitions, image sizing and pruning, prompt caching, server-side compaction, batched tool calls, a sandboxed shell, and trajectory recording. The browser demo in the `claude-quickstarts` repository is deliberately minimal and refers readers to this quickstart for those techniques.